Reduce Latency is the Claude Platform docs page about latency on the Claude API. It does two jobs: it lists ways to bring latency down, and it says how to measure latency. The page sits under the `test-and-evaluate/strengthen-guardrails` path, at the full address `https://platform.claude.com/docs/en/test-and-evaluate/strengthen-guardrails/reduce-latency.md`, which returns Markdown when fetched.